An "always allow" or "auto-approve" setting can be a problem for someone using Thomson Reuters CoCounsel Legal in Claude. If such a setting would let Thomson Reuters content be routed or exposed to a prohibited tool, for example a third-party AI service whose primary purpose is legal or accounting analysis, the user must not rely on it. Configuring the connected environment to prevent that exposure is the user's own responsibility under the Usage Terms of the CoCounsel Legal connector.